**Dropping the `ContentBlockParam` wrapper from Java system messages (Claude API, SDK v3)**

In Java SDK v2, a text block had to be wrapped before it went into a system message. Version 3 (API version `2026-10-21`) removes that step:

```java
// Before
builder.addSystemMessageOfBlockParams(List.of(ContentBlockParam.ofText(textBlock)));

// After
builder.addSystemMessageOfBlocks(List.of(textBlock));
```

System blocks are now `TextBlockParam`. Beta code creates them with `ofText`, `ofToolAddition`, or `ofToolRemoval` on `BetaSystemMessageParam.Content.SystemMessageContentBlock`. The change comes from the system role getting a dedicated content class, accepted by `addSystemMessage` and named `SystemMessageParam.Content`.